A hiking club's website looks up trail write-ups in its own index, glues them into one prompt string, and hopes Claude repeats the right link. The club wants every claim tied to the page it came from.

The Claude API C# SDK has a block for retrieved material: `SearchResultBlockParam`. It carries a `Source`, a `Title`, text `Content` and a citations setting, and it goes in the same `List<ContentBlockParam>` as the question:

```csharp
Content = new List<ContentBlockParam>
{
    new SearchResultBlockParam
    {
        Source = "https://example.com/trails/ridge-loop",
        Title = "Ridge Loop",
        Content = [new() { Text = "The loop is steep near the summit." }],
        Citations = new() { Enabled = true },
    },
    new TextBlockParam { Text = "Is Ridge Loop steep?" },
},
```

Citations of search_result blocks come back as `CitationsSearchResultLocation`, with `Citations` in the plural. The type exposes `CitedText` and `Source`, read from a response `TextBlock` named `text`:

```csharp
foreach (var citation in text.Citations ?? [])
{
    if (citation.Value is CitationsSearchResultLocation s)
        Console.WriteLine($"{s.CitedText} ({s.Source})");
}
```